Some work that stays on the cloud provider side isn't reported as left behind in Claude Desktop's migration status file. A Code session in an untrusted folder is one case, and so is a session on an SSH host when the matching local folder isn't trusted, because Claude doesn't offer to migrate either to Claude Enterprise. Chats begun with the cloud provider once the migration has happened go unreported too. None of these ever appear in the `gaps` field of `history-import-status.json`, which version 4.16336.0 and later write.